**Allow images and PDFs by URL in Claude Managed Agents sessions**

**Allow images and PDFs by URL**, once turned off in the Claude Console, removes `url`-sourced images and PDFs from Claude Managed Agents sessions without stopping them. The agent carries on minus those files, even ones sent while the setting was still on. Turning the setting on again does not return a dropped file; it has to be sent in a new message. The setting is offered only on the Claude API, Claude Platform on AWS, and Claude Models on Google Cloud (Anthropic managed).